A podcast producer, away from her desk, texts her Claude Code assistant asking for a long episode summary plus two files from her Mac. She wonders whether such a long answer can be sent and how the files will show up.

In the iMessage plugin for Claude Code, the assistant sends to a chat with the `reply` tool. It takes `chat_id`, which identifies the chat, and `text`, the message itself. An optional `files` parameter carries attachments, which are given as absolute paths.

Length is handled by the tool, since `reply` auto-chunks text, breaking a long summary into pieces. The files are not embedded in the text: they send as separate messages after it. On her phone, the producer would see the summary first and then the two files.